**Ways to take back access to a Claude artifact, compared**

Each method of ending access has different side effects. Sharing settings are changed in Claude on the web or Claude Desktop, since Claude for iOS and Claude for Android can't change them.

| Action | Where it applies | Result |
|---|---|---|
| Click "Share" and choose "Only you" under Who has access | Pro, Max, Ultra | Sharing stops, but people invited by email (beta) keep their access. |
| Click "Share" and choose "Only people invited" | Team, Enterprise | This is the way to stop sharing on these plans. |
| Change access to "Only you" | Team, Enterprise | Everyone invited from outside the organization loses access, and their invitations are removed. |
| Open a person's access level and select "Remove" | Anyone you added | That person is removed. |
| Delete the artifact | Artifacts with invitees | Everyone invited loses access. |
| Click "Unpublish" | Published chat artifacts on Free, Pro, Max, Ultra | Access is revoked, and the artifact can't be published again. |

On Team and Enterprise plans, owners have an added control: they can remove outside access to individual artifacts.

"Unpublish" permanently deletes the personal and shared storage data the artifact used, and sharing the content later requires a new artifact.

Legacy artifacts, which show "Publish" or "Share & copy link" instead of "Share," can be unshared only by their creator. They can't be transferred, and they're absent from Published artifacts in Organization settings > Artifacts. If the creator has left, the organization can re-add that person with the same email address to unshare the artifact. Enterprise plans can instead permanently delete the originating chat through the Compliance API.